**What the SDK adds for you, and what it leaves to you**

When SDK code talks to a self-hosted Claude Managed Agents server, one beta is handled for you and one isn't. Session calls attach the Managed Agents beta on their own. The beta for the preview Files API is your job, and it travels with the individual call instead of living in client-wide settings. In Python, that means naming `self-hosted-files-2026-12-09` in the call's `betas` list:

```python
betas = ["managed-agents-2026-04-01", "self-hosted-files-2026-12-09"]

with client.beta.files.with_streaming_response.download(
    file.id, betas=betas
) as content:
    content.stream_to_file(file.id)
```